**Q: How is my Claude usage actually counted? I figured it was only the text Claude writes back to me.**

It covers more than the reply. Claude usage is counted in tokens, which are small units of text that Claude processes. Reading your prompt, processing files, thinking and writing responses are all measured that way, and all of it draws from your usage limit. Two settings affect how fast the limit goes. The model determines what each token costs, and in general a more capable model costs more per token. The effort level affects how many tokens a task uses, so higher effort produces more thorough responses but takes longer and uses your limits faster.